A travel company is building two features and wants each to mix a cheap Claude model with a highly capable one. The itinerary agent mostly does routine steps and occasionally faces a tough rebooking choice. The guidebook builder has to summarize eight hundred hotel listings. The developer wonders whether one design covers both.

Claude Platform has two common multimodel patterns, and they differ in what gets handed off. An executor model escalates hard decisions to an advisor model. An orchestrator model delegates bulk work to lower-cost worker models.

The itinerary agent needs to pass along a difficult choice, so it fits the executor-advisor pattern, with the rebooking question going to the advisor. The guidebook builder needs to pass along volume, so it fits the orchestrator-worker pattern, with the listings going to workers. Both pair a lower-cost model with a frontier model so that most tokens are billed at the lower rate.